A robotics team wants Claude in Slack to make changes in its firmware code while only consulting the shared hardware specs. The developer expected one list of repositories with a permission flag on each entry and can't find the flag.

A Claude Tag Bundle expresses this with two separate lists in the Claude Tag API (beta, Claude Enterprise organizations only). The write access list is in `repositories`, and the read-only list is in `read_only_repositories`. Firmware goes in the first and specs in the second:

```json
{
  "repositories": ["acme/firmware"],
  "read_only_repositories": ["acme/hardware-specs"]
}
```

Field names vary by SDK language. C# and Go use `Repositories` and `ReadOnlyRepositories`. Java and PHP spell the read-only field `readOnlyRepositories`. Update Bundle Repositories takes one list or both.